A reviewer is reading a junior colleague's bridge between C# and a native video library. Text, byte buffers and callbacks all cross the boundary, and he needs a standard to check each one against.

The Zoom plugin's Video SDK Windows guide, in Anthropic's knowledge-work-plugins repository, includes a C++/CLI wrapper checklist with an item for each kind of traffic. Callbacks use `gcroot<T^>` in native handler classes, which keeps the garbage collector from moving or collecting the managed object while native code holds it. Strings use `marshal_as<std::wstring>` or `gcnew String()`. Arrays use `pin_ptr` from managed to native and `Marshal::Copy` from native to managed:

```cpp
pin_ptr<Byte> pinned = &data[0];
Marshal::Copy(IntPtr(buffer), result, 0, length);
```

The checklist also says to expose callbacks as C# events, to document which thread callbacks fire on, and to document the events' threading requirements.